Lena's insurance analytics team reaches Claude through Amazon Bedrock from a Java application. To judge how large a prompt is, she divides its character count by a rough constant, and she would like a real measurement from the client she already uses.

Version 3.24.0 of the Anthropic Java SDK, released 2026-12-16, added support for token counting on the Bedrock client. With that version or a later one, she can count tokens through the Bedrock client and retire the character-based guess.

A second Bedrock addition landed the same day in version 3.23.0 (2026-12-16), which added IAM user and root user caller types for Amazon Bedrock. Upgrading to 3.24.0 brings in both. Because the two versions share a release date, Lena should check the version number itself: token counting came with 3.24.0, not 3.23.0.